The estate-and-tax-brief skill in Anthropic's Claude for Financial Advisors plugin requires every flagged mismatch, whether High, Medium or Low, to end with a referral. The flag recommends that the advisor involve the household's estate attorney before advising the client on next steps, and it names the attorney when one of the brief's sources names one. The skill offers this sentence instead of a fix. The standing not-legal-advice note at the top of the brief does not discharge the requirement.